Tomasz manages app registrations for a university department. A colleague asks him to let Claude Desktop on 3P use the browser whenever the operating system's Microsoft account picker fails during gateway sign-in. He needs to know what to change in Entra ID.

This is the browser fallback (`browserFallback`, Claude Desktop 19.28495.1 or later, for sign-ins using `inferenceGatewayOidc` or `inferenceIdpOidc`). Under **Mobile and desktop applications**, he registers the OS identity broker's redirect URIs plus the loopback address:

```text
ms-appx-web://Microsoft.AAD.BrokerPlugin/APPLICATION_CLIENT_ID
msauth.com.anthropic.claudefordesktop://auth
http://127.0.0.1/callback
```

The first is for Windows, with the registration's own Application (client) ID substituted, and the second is for macOS.

Registering `http://127.0.0.1/callback` has a side effect: Entra ID then accepts a browser sign-in for that registration on any device. If the department relies on brokered sign-in alone, Tomasz should leave the fallback off.